Automatic capture of every user action, retroactive analysis and "no tagging needed" are three points made together in a single line of a Claude marketplace listing. The product they describe is Contentsquare, an experience analytics platform for digital businesses whose plugin can be added to Claude so that users can ask natural language questions about their analytics.